**Edits that fail the prefix check**

The prefix check on models with preserved thinking, including Claude Sonnet 5.5 and Claude Opus 5.6, fails a resent thinking block when the content before it differs from when the block was produced. These edits count:

- altering `system` or `tools`, even one word of a tool description
- changing, inserting, moving, or deleting an earlier message, whatever its role
- changing text that comes before the thinking block inside the block's own message